**Q: I've been writing cleanup code for Claude Tag, and I'm assuming a second detach of the same Bundle from a Slack channel comes back as an error rather than a success. True?**

That's true. Detach Bundle in the beta Claude Tag API removes a Bundle from a Slack channel or a Slack workspace. You identify the attachment, called a Bundle Target, by its `target_id`:

```
DELETE /v1/organizations/claude_tag/bundles/{bundle_id}/targets/{target_id}
```

A repeated detach returns 404. Cleanup code that may send the same request twice should expect that status on the second call. After the detach, Get Bundle Target, the GET on that same path, also returns 404.